**Filling in a feature matrix. For the ZDR column, what goes next to interleaved thinking?**

Put "eligible", with a footnote. Interleaved thinking, the Claude feature in which the model reasons about a tool result before its next call or its answer, is eligible for zero data retention (ZDR). The footnote is that restrictions apply to Covered Models, so a bare "yes" would overstate it. Before marking a specific model as clear, check whether it's a Covered Model and what the restrictions say.

For neighboring columns, the feature is part of adaptive thinking, on by default in the Messages API and always on in Managed Agents.